# Style Rules for Maintaining a Claude System Prompt Across Model Versions

These rules are for teams whose prompts outlive the Claude model they were written for. The evidence is Anthropic's support-desk evaluation on Claude Opus 5 and an example run of `/claude-api prompt-audit`, the Claude Code command that flags prompt text and request code meant for another model.

**Rule 1: Classify old text by what it costs.** An instruction the newer model follows too literally is a money problem. Text that no longer fits the model is an accuracy problem. The evaluation found three cases of the second kind on Claude Opus 5, and removing any one of them restored accuracy:

- a thinking setting that had been retired,
- rules in conflict with each other,
- a hand-rolled scratchpad at odds with the model's own thinking.

**Rule 2: Read rules in pairs.** Two sensible lines can be impossible together. The example prompt asked the agent to confirm before each refund and also to process each eligible refund at once. It also wanted a complete recap inside a three-sentence limit.

**Rule 3: State a check once, and say exactly what it compares.** The example's old rule told the agent to verify twice by re-fetching the order, re-checking every figure and reviewing the reply a second time. The audit's replacement reads:

```text
Before submitting a refund or an escalation, re-fetch the order and confirm
every figure in your reply matches the fresh lookup.
```

**Rule 4: Leave real requirements in place.** The audit did not change the refund window, the tone requirement or the quality bar, and it listed all three as deliberately left alone.

**Rule 5: Apply these rules beyond the system prompt.** Tool descriptions and skills tend to carry the same leftovers, so audit them as well.